Compliance API use cases fall to security, legal, and compliance teams, who call it to audit Claude activity, retrieve or delete content, and feed events into downstream tooling. What a customer can reach depends on the kind of organization. The Activity Feed is open to both Claude Enterprise and Claude Console customers. The content endpoints, meaning chats, files, projects, project attachments, and sessions, serve Claude Enterprise data only.